A platform engineer has been pasting Claude task instructions into a chat thread and asking coworkers to set them up by hand. Half the company has missed the message, and he asks the Claude admin for a proper way to get the material out.

Admins have three routes for distributing skills (instructions for a task) and plugins (installable bundles of skills and connectors) in a Claude organization:

- **Admin-provisioned skills:** an admin provisions a skill for users, as with a branding skill given to everyone.
- **Group-scoped plugins:** an admin controls which groups see or auto-install a plugin.
- **A GitHub-synced marketplace:** a marketplace that is synced with GitHub.

For a skill that the whole company needs, the admin provisions it directly. For a bundle only developers use, a plugin scoped to Engineering is the better match.